Writing the on-call runbook for a food-delivery support bot, an engineer asks which problems would make Anthropic stop calling the bot's server, and how many failed calls are tolerated.

Besides a `3xx` response, two conditions auto-disable a Claude Managed Agents webhook endpoint (beta on the Claude API and Claude Platform on AWS, header `managed-agents-2026-04-01`), each with a machine-readable `disabled_reason`:

* The URL resolves to a non-public IP address when Anthropic connects. Disabling is immediate, with `auto-disabled: endpoint URL resolved to an invalid address`.
* Deliveries fail continuously for a sustained period, giving `auto-disabled after sustained delivery failures`.

The second case has no failure count to write down. The trigger is how long the endpoint has been failing without interruption, and a single `2xx` resets the window. One event that fails intermittently can't disable the endpoint.